**How much browser toolset knowledge helps with desktops?**

Most of it does. If you have customized a browser driver, handled its errors, started calls while a response was still streaming, or written a loop without the tool runner, those techniques largely work for the beta computer toolset in the Claude Python and TypeScript SDKs too. Expect a few differences, such as the text used for skipped calls. Three browser features have no desktop counterpart: state reports, file policies, and URL policies. The shared constructor options are named `confirm`, `configs`, and `tool_configs`, the last spelled `toolConfigs` in TypeScript.